**Will those "safety check separate from auto mode" denials pile up and make Claude Code pause auto mode?**

On v2.1.225 and later, no. When a separate API safety check blocks the auto mode classifier's request because of earlier conversation content, Claude Code denies the action, tells Claude that this isn't a judgment that the action is unsafe and that it should move on to other tasks instead of retrying, and leaves the denial out of auto mode's pause thresholds. Before v2.1.225, Claude Code did count these refusals toward the thresholds, and it returned the same rejection message as a genuine block from the classifier.